Writing bucket-creation scripts by hand is how the developer of a comic-book lettering assistant usually helps clients. A publisher will host its own storage, and she has started drafting one.

She can stop. For a customer-held Enterprise Frontier Safeguards (EFS) bucket on Claude Platform, what the customer runs comes from the Claude Console, however the bucket was registered.

If she connects the bucket in the **Connect storage** dialog box, the material appears at **Create in AWS** or **Create in Google Cloud**, and she gives the publisher what that step shows. If she registers it with the Admin API, she goes to the Console afterward. There she gets the setup file and its commands for Amazon S3, or the Terraform file and commands for Google Cloud Storage. The publisher runs them and confirms when it has finished.